Priya runs operations for a small logistics firm and has to tell the whole company that the office is moving. She has the details in her head but no patience for shaping them into a tidy workplace message. The partner-built Slack plugin in the GitHub repository anthropics/knowledge-work-plugins includes a command for this job, `draft-announcement`, defined in partner-built/slack/commands/draft-announcement.md. Its description reads: "Draft a well-formatted Slack announcement and save it as a draft."

Priya runs the command and supplies the topic or context as its arguments, which the command file refers to as `$ARGUMENTS`. Claude works from that text, for instance her notes about the new address and moving day, composes a formatted announcement, and, after she approves it, stores the result as a draft in Slack.